"Amazon Bedrock API key" and "bearer token" refer to the same credential, and the first term is the one AWS uses. Holding one lets a client call Claude in Amazon Bedrock on the `bedrock-mantle` endpoint without signing its requests with AWS credentials. It is the least preferred of the three authentication paths, behind the Bedrock service role and IAM assumed roles, because AWS recommends signing with temporary AWS credentials whenever possible. Reach for it when your software can't sign requests.